"Hardcoding the example" is one of the failure modes listed in the gotchas file of the build-agent skill in Anthropic's Small Business plugin. A skill built around one specific run works exactly once: the owner runs it next month, gets nonsense and never opens it again. The bad example names the Continental commission file for June and 34 policies booked. The file's rule for a good skill is: "Fixed: the sequence, the sources, the rules. Varies: the month, the carrier, the counts."